Kenji handles help desk tickets at an engineering consultancy. While scanning the LLM gateway's logs for Claude Desktop on 3P traffic, he finds `400` responses from the provider whose message says that a block is `bound to a different conversation`. No one has been moving text between chats, so the wording puzzles him.

The message comes from preserved thinking. On models that have it, the provider ties each thinking block to the `system`, `tools`, and `messages` content that came before it, and a session sends earlier thinking blocks back in later requests. The provider can answer with this `400` when the earlier content has changed. That change can happen, for example, in the gateway or after a Claude Desktop update.

Kenji checks whether the gateway alters those three fields. He also confirms that it forwards the rejection unchanged, which lets the session remove the earlier thinking blocks and retry.